# Design Note: Moving to Centralized Skill Distribution in Claude Enterprise

**Context.** A staffed central team already owns how internally built tools are made and scaled, and Claude customizations (skills and plugins) should run through it. The Centralized posture fits this case.

**Design.** The central team builds and vets everything, and members install from what is published to the organization.

- Skill sharing, the direct member-to-colleague route, is off.
- Publishing, the route for member submissions to the organization library, is set to "Off".
- Owner provisioning is the only distribution path.

**Why "Off" doesn't block the central team.** That value stops members from submitting, but Owners can still add skills for the whole organization directly. At the other end, "Open" would let submissions publish with no review.

**How provisioned skills behave.** A skill uploaded by an Owner lands in every member's skills list, enabled by default, and any member may toggle it off for themselves. Only Owners and people whose role has Libraries set to "Can manage" can add or remove these skills.

**Trade-off.** Everything in use meets the organization's standards, and spread is slower.

**Migration risks.** Skills published under an earlier, looser value don't disappear when Publishing becomes stricter. They remain in the library until an Owner removes them, so the heavily used ones need a review against the new rule, followed by removal of any that fall short. Removal is permanent: the skill and all its versions are deleted for everyone, and members who have it turned on lose it immediately.